An error handler in an e-commerce product-description generator contains this comment: "If the permission upgrade fails, the old setup keeps working." The developer wrote it while adding `offline_access` for shops already linked with `billing:attribution`.

The comment is unsafe. The generator uses Linked billing (beta, Claude API), where a connection between a customer's Claude organization and one of your user profiles lets you charge requests to that customer. Changing scopes makes the code exchange end the old connection and create a new one. When that exchange fails with a 5xx response, the old connection might be gone already. Requests that you bill to the shop are then refused until a new exchange succeeds.

Treat the 5xx as a possible interruption. Send the shop to approve again with the new scopes, and if that exchange returns `invalid_grant`, unlink the shop and have it link again.